`anthropic-workspace-id` is the header that names a workspace when a Claude API key is not scoped to one workspace. In the Anthropic Python SDK, it is set through the `default_headers` argument of the client constructor, a dictionary that maps the header name to the workspace ID. In the example, `wrkspc_...` stands for the actual ID.

```python
import anthropic

client = anthropic.Anthropic(default_headers={"anthropic-workspace-id": "wrkspc_..."})
```